**A required-looking field that a call can omit**

A call to the built-in `Monitor` tool in the TypeScript Agent SDK passes validation without `timeout_ms`, since the schema supplies the default. That default-filling is also why the exported type declares the field without a question mark. The remaining fields are `description` and one event source: a `command` string, or a `ws` object (Claude Code v2.1.195 or later) with a `url` and an optional `protocols` string array.

```typescript
const input: MonitorInput = {
  description: "Follow events",
  timeout_ms: 300000,
  ws: { url: "wss://example.com/feed", protocols: ["v1"] }
};
```

The type describing this is `MonitorInput`.